The pattern selection guide in Anthropic's "Building Effective AI Agents" lists the work best suited to each agent architecture. Single agents work best for customer service processes for well-defined product categories, document processing with clear business rules, code review and basic development tasks, and routine analysis and reporting. Sequential workflows work best for multi-step approval processes, content creation pipelines (draft → review → publish), data transformation and validation, and compliance checking with multiple criteria.